Late on a Friday, Omar, the on-call engineer at a publishing house, needs to take one service account out of one workspace. He has a terminal open and doesn't want to write a program for a single change.

One curl call to the Claude API's Remove Workspace From Service Account endpoint does it:

```bash
curl https://api.anthropic.com/v1/organizations/service_accounts/$SERVICE_ACCOUNT_ID/workspaces/$WORKSPACE_ID \
    -X DELETE \
    -H 'anthropic-version: 2026-10-21' \
    -H "Authorization: Bearer $ANTHROPIC_API_KEY"
```

Omar sets `SERVICE_ACCOUNT_ID` and `WORKSPACE_ID` to the two IDs. The variable name `ANTHROPIC_API_KEY` can mislead: the bearer value must be an OAuth access token with the `org:admin` scope, because Admin API keys are not accepted. He can obtain the token from `ant auth login --scope org:admin` or from a workload identity federation rule. If the workspace is archived, the call returns 400.